**Letting code inside the agent's environment post follow-up messages**

*Design idea: a helper running in the agent's environment reuses the credential it finds there to post `user.message` events back to the session. It saves a hop through our server. Any catch? It's Claude Managed Agents with async tools.*

That design gets rejected. A `user.message` event sent with a credential that Anthropic issued to the agent's environment returns a 403 or a 400. The same happens with a credential that is limited to one session. In a Managed Agents (beta) session with async tools, the fix for both is to send the message from your application instead, so keep the hop through your server.